Gambit Robotics compared Claude with other AI models while building its real-time cooking device. According to Anthropic's case study on the company, Claude followed 10–15% more prompt rules than the other models Gambit tested, and it kept response times fast while doing so. For Gambit, the result was fewer hallucinated steps, more consistent output and less manual correction.